**Q: If I send a deck from Claude Design to Gamma, I assume it arrives as something I can still edit? And what does the Miro link do?**

According to Gamma, your assumption is right. Gamma says it built the Claude Design connection with Anthropic "so anything you design in Claude can move straight into Gamma, fully editable, the moment you want to take it further."

Miro describes its connection in terms of teamwork. It says that connecting with Claude Design means a concept can land early on Miro's shared canvas, ready for the whole team to refine and build on together. Both descriptions are the partners' own, quoted on Anthropic's Claude Design product page.